At a publishing house, two finance managers review staff appeals for more Claude usage from an emailed list. A manager sometimes opens an item hours later, after the other manager has already settled it. The review page should show the current state before offering any buttons.

The Spend Limits API for Claude Enterprise organizations returns a single increase request by ID at `GET /v1/organizations/spend_limit_increase_requests/{id}`. The Python SDK equivalent is:

```python
import anthropic

client = anthropic.Anthropic()

increase_request = client.beta.organization.spend_limits.increase_requests.retrieve(
    "slir_01AbCdEfGhIjKlMnOpQrSt"
)
print(increase_request.status)
```

The `status` is `pending`, `approved`, or `denied`. The last two are terminal, so the page can hide its buttons unless the value is `pending`. This read needs an Enterprise Admin API key with the `read:spend_limits` scope; Claude Console organizations cannot use the API.